# Decision guide: wait for Claude, or step in?

Several Claude Code tool errors carry their own recovery instructions for Claude. For each of the three below, one condition decides whether you need to act.

**The PowerShell tool refused a command over an invisible character (U+FEFF or U+180E).**
- *Wait* if Claude wrote the command. The message explains to Claude how to rewrite it.
- *Step in* if the message follows `No shell command in <name> was run`. The character sits in a skill or command file, and it must be found there and removed.

**The Read tool returned `File is too large to read as an image (the limit is 128MB)`.** Read loads no more than 128 MB from an image file, and it read nothing from this one.
- *Wait* if Claude went on to resize the image or open a smaller copy.
- *Step in* if Claude stopped. Export a version under 128 MB, at a lower resolution for instance, and tell Claude to use it.

**The Agent tool returned `subagent_type is required: the general-purpose agent is not available in this session`.** Claude left out `subagent_type`, and the session has no general-purpose subagent as a fallback. Either `CLAUDE_AGENT_SDK_DISABLE_BUILTIN_AGENTS=1` is set in non-interactive mode, which takes away all built-in subagents, or the main-thread agent's `tools: Agent(...)` allowlist omits `general-purpose`.
- *Wait* in most cases. The message names the subagents that do exist, so Claude can retry with one.
- *Step in* if the failures repeat. Put `general-purpose` on the allowlist, or unset the variable.

On versions before v2.1.235, that last call failed with `Agent type 'general-purpose' not found` instead.